**Result rows for failed Claude API calls**

A result row records what happened on one case of an eval. When the Claude API call fails during that case, the row must contain:

```
status: error
```

It must not contain `grade: 0`. To confirm that the eval runner handles failures this way, induce an API error on purpose before the paid run and read the row that it writes.